**Q: Do all our writers have to re-explain word counts and house style to Claude Cowork every time?**

No. Save those rules as a skill of your own. While working on the task, tell Claude your rules, such as your brand's word counts and voice references. Then ask:

```
Make what we've done in this task so far into a skill called /repurpose-webinar.
```

Review the skill, and save it if Claude hasn't already done so. From then on, `/repurpose-webinar` runs with your standards, carrying the word counts, structure, and voice references you set. Share it with teammates so every content writer starts from the same baseline and nobody has to re-derive the house style.